**Q: My lab has a Claude Team plan. Can I just add Claude Science myself like my friend on Pro did?**

Only after an Owner has acted. On Team and Enterprise plans, an Owner of the organization turns on Claude Science first, in **Organization settings > Claude Science** (claude.ai/admin-settings/claude-science). Claude Science is the set of plugins and interactive viewers for data analysis and literature search in a Claude chat.

After it is on, check whether you already have the plugins, since an Owner may have installed them for you. If no Owner has done that, add them yourself at claude.ai/science. Your friend skipped the Owner step because Pro, Max, and Ultra users add the plugins directly at claude.ai/science on a computer.